**Q: What gets sent when I click Allow or Deny in the assistant-ui Managed Agents quickstart, and which id goes in it?**

The click on a pending `bash` command becomes a `user.tool_confirmation` event sent to the Claude Managed Agents session. A denial looks like this:

```json
{ "type": "user.tool_confirmation", "tool_use_id": "sevt_...", "result": "deny",
  "deny_message": "Not on this box." }
```

The `tool_use_id` is the event id of the tool-use. According to the README of Anthropic's assistant-ui quickstart, a denial reaches the agent as the tool's result, so it adjusts instead of retrying. Confirmations are batched into one send: two clicks made in the same beat travel together, because racing sends can be rejected mid-resume.